**What has to go in the JSON body when I create a credential for a Claude Tag Bundle?**

Three fields are required by the Claude API's beta Create Bundle Credential endpoint. `allowed_hosts` names the hosts that receive the credential, `auth` describes how it authenticates, and `display_name` gives it a name. That name must fit on one line and can run to 255 characters. A fourth field, `path_prefixes`, is optional and narrows the credential to certain paths.

```json
{
  "display_name": "Reports service",
  "allowed_hosts": ["reports.example.com"],
  "auth": {
    "type": "bearer",
    "headers": [{"name": "X-Api-Key", "value": "abc123"}]
  },
  "path_prefixes": ["/v2/"]
}
```

Send the body to `POST /v1/organizations/claude_tag/bundles/{bundle_id}/credentials`.